**`LoggingLevel` in MCP**

`LoggingLevel` is the Model Context Protocol (MCP) type that states the severity of a log message. It has eight values, which map to the syslog message severities specified in RFC-5424:

```typescript
LoggingLevel:
  | "debug"
  | "info"
  | "notice"
  | "warning"
  | "error"
  | "critical"
  | "alert"
  | "emergency"
```

The type is deprecated as of protocol version 2026-07-28, under SEP-2577. Deprecation does not remove it immediately, since `LoggingLevel` remains in the specification for at least twelve months.